When a Claude Enterprise member belongs to two custom roles, one granting a model and the other not, the member can run that model in Claude Code, because a grant from any single role is enough. Admins can also disable a model for the whole organization, which removes members' access, with the exception that the **Auto** setting can override this in Chat and Cowork. These role-level and org-wide scopes make up organization model restrictions, which need Claude Code v2.1.187 or later.